Reaching the five-hour session limit or a weekly limit in Claude doesn't have to halt a task until the reset. People on paid plans, including Pro, Max, Ultra, Team, and seat-based Enterprise, have a purchasable way to keep going. It is called usage credits, and it must be enabled for work to carry on using those credits once the limit is hit.